Whether your GitHub organization already appears in the table on Claude's Git providers page (in Organization settings) determines the next step when setting up Claude Tag. A row with the status **Not linked** needs only the **Link** button beside it. With no row at all, the Claude GitHub App has to be installed on github.com, which you start from **Add organization**; the row then reads **Connected**. GitHub SSO can also hide an organization from the table.